Tineo supports planning as a group through shared itineraries, polls and checklists. The travel-planning service, which connects to Claude as a marketplace plugin, says these features are there "so everyone can help shape the trip and keep up with changes." Through the plugin, Claude can also invite travel companions and assign travelers to individual plans.